# Operations handoff notes: who can do what with Claude API user profiles

These notes are for the operations engineer supporting a team that is adding user profiles, the Claude Platform records that attribute Claude API requests to individual end customers.

**Two jobs, two credential bars.** Both credentials come from the organization that serves end customers.

| Job | Credential |
| --- | --- |
| Create and manage profiles | Access token with the `workspace:developer` scope (Workload Identity Federation is one way to get it), holding the developer role or higher |
| Send profile IDs on requests | Any credential that can call the Messages API |

Nobody has to issue an Admin API key for this work. Services that already call the Messages API with that organization's credentials can send IDs with what they have.

**Workspaces.** The scope's name mentions a workspace, but a profile belongs to the whole organization. Don't provision a profile for a workspace. One ID is accepted on requests through any workspace in the organization, except a workspace with a different user profile attached. If someone asks you to replace or remove such an attachment, the answer is that it can't be done.

**If the team uses Claude Code.** Once the organization and credentials are ready, a developer runs `claude update` and then, inside Claude Code in the repository that builds the requests:

```text
/claude-api user-profiles
```

This subcommand is part of the bundled Claude API skill. It has these checkpoints:

1. The developer approves its plan before any code is edited.
2. It asks before sending test requests to the API.
3. An engineer reviews the new code.
4. IDs start flowing only after the setting named in its final report is turned on.

Until that last step, requests from the new code carry no profile ID.